The infringement-triage skill in the ip-legal plugin of Anthropic's claude-for-legal repository says to open a matter when two conditions hold: no matter is currently active, and the practice is private. It explains that infringement triages often lead into cease-and-desist drafting or takedown routing. The triage, the cease-and-desist and any downstream response therefore belong together in one workspace.